**`/ip-legal:matter-workspace list`**

`/ip-legal:matter-workspace list` is a subcommand of the matter-workspace skill in the ip-legal plugin, part of Anthropic's claude-for-legal repository. A matter is one client or engagement kept in its own folder and named by a slug. The command enumerates `matters/*/matter.md`, reads each file's front-matter or first few lines to extract status, and prints a table with these columns:

| Slug | Client | Matter type | Status | Opened | Active |
|---|---|---|---|---|---|

The currently active matter is marked with `*`. When closed matters exist in `_archived/*`, they are shown under a separate "Archived" heading.